Two per-message fields, `sent_by_user_id` and `content_unavailable`, add context to remote (cloud) session transcripts from the Compliance API for Claude Enterprise. The first identifies the user who sent a given user message, but only on agent-owned sessions and only when a sender is attributable. Otherwise it is `null`, and assistant messages always have `null`. The second is set to `true` when none of a message's content can be returned, for example because it exceeds size bounds.

```json
{
  "sent_by_user_id": null,
  "content_unavailable": false
}
```